You need to disconnect a Slack workspace, claude.ai refuses, and the Claude Tag API (beta, limited to Claude Enterprise organizations) cannot do it either. Some changes fall into this gap. The way through is for an organization owner to disable Claude Tag read-only mode, the setting that limits manual changes. Plan to have an owner re-enable it afterward, because no manual change is refused by the mode while it stays off.